**Setting up the shared HTTP client for a garage chatbot**

Mechanics use a car-diagnostics chat whose conversations live on the server and whose long answers should be continuable after a pause. The developer is writing one HTTP wrapper and needs to decide what it attaches to each call.

That design combines two things on the Claude API: message threads and Resumable Messages, the beta feature that resumes a paused turn with a token. The wrapper must send both beta headers, `message-threads-2026-08-12` and `resumption-2026-10-08`, on every request of the thread. The opening question, ordinary follow-ups and resuming requests all need the pair.

The wrapper also shouldn't treat the resumption token as a required field. A response on a thread might not get a token, so the code needs a separate branch for that case instead of sending a continue request that has no token to carry.